**Troubleshooting: an MCP server returns 400 with error code `-32001`**

*Applies to:* the Streamable HTTP transport of the Model Context Protocol (MCP) as designed in SEP-2243 (created 2026-02-04). The proposal is Final and preserved as a historical record, so later protocol changes appear only in the current specification. It defines two standard headers copied from the body: `Mcp-Method` from `method`, and `Mcp-Name` from `params.name` or `params.uri`.

**Causes that require this response**

- The method differs: the header is `Mcp-Method: tools/call` while the body has `"method": "prompts/get"`.
- The name differs: the header is `Mcp-Name: foo` while the body has `"params": {"name": "bar"}`.
- `Mcp-Method` was never sent. A valid body does not rescue the request.

**A related rejection**

Method values are case-sensitive. A server MUST reject `Mcp-Method: TOOLS/CALL`, so check whether something in the client uppercases the value.

**Things a conforming server accepts**

If one of the following is the only oddity in the request, the server is at fault for refusing it.

- The capitalization of the header name. HTTP header names are case-insensitive, and the server MUST accept both `mcp-method: tools/call` and `MCP-METHOD: tools/call`.
- Whitespace around the value. `Mcp-Name:  foo ` matches `"params": {"name": "foo"}`, because the server MUST trim whitespace as the HTTP spec describes.
- Hyphens and underscores in tool names. `my-tool-name` and `my_tool_name` are sent unchanged by the client and accepted.
- Special characters or query strings in resource URIs. `file:///path/to/file%20name.txt` and `https://example.com/resource?id=123` are also sent as-is and accepted.